**Q: I mostly handle vendor contracts, and a colleague sent me the product-legal plugin. Who is it actually meant for?**

A: The product-legal plugin, in Anthropic's claude-for-legal GitHub repository, is for people who review product launches, marketing claims and feature risk. Its setup skill, cold-start-interview, describes that work as "the legal side of shipping" and says so in the first lines it has Claude show you. The same opening asks "Not your area?" and points anyone outside that work to another command:

```
/legal-builder-hub:related-skills-surfacer
```

If launches, marketing claims and feature risk aren't what you review, that command is where the cold-start interview sends you.